A freelance bookkeeper has just started using Claude Cowork and hasn't installed any extras. She has a folder of client spreadsheets to work through and wonders how much Claude can do before she adds anything.

Out of the box, with no plugins installed, Claude Cowork has four abilities. It can read her files, run code in a sandbox, browse the web, and connect to a growing list of apps through MCP connectors, the integrations that link Claude to other tools. Reading her spreadsheets falls within that built-in set, so she needs no plugin for it.

Plugins go further than this baseline. They package skills, subagents, and connectors around a specific job. File access, sandboxed code, web browsing, and app connections are already part of Claude Cowork itself.